Search result content blocks on Claude Platform are blocks with `"type": "search_result"` that carry a developer's own content into a request. They let Claude cite that content the same way it cites web search results. Each citation includes the source and title that the developer supplied in the block. The intended use is RAG (Retrieval-Augmented Generation), where Claude answers from retrieved documents and needs to attribute its answers to them.